An engineer has access to the AWS account, but a colleague is the admin allowed to accept Anthropic's terms for zero data retention (ZDR) on Amazon Bedrock. What the colleague needs is a link, treated as a secret, plus the account ID, the name of the organization to sign in to and the linking instructions:

```text
https://portal.anthropic.com/partner-login/aws#applicationToken=<application token>
```

The token for that link comes from the AWS CLI, where the engineer turns on outbound identity federation and then files the request:

```bash
aws iam enable-outbound-web-identity-federation

aws bedrock start-trusted-access-program-account-application \
  --program-identifier anthropic-zdr-platform \
  --region us-east-1
```